When a result from one of the employment-legal plugin's skills feels wrong, the plugin's guidance is that this usually signals a position to tune in the practice profile, the saved configuration, and that the output itself will identify which one. The profile is described as improving the more the plugins are used. Users receive this guidance in the "Your practice profile learns" note, which Claude is instructed to give at the end of the `cold-start-interview` skill in Anthropic's claude-for-legal repository.